The Zoom Team Chat API, which posts messages as an authenticated user, has these key characteristics in the Zoom Plugin's API Selection Guide. Its message endpoint is:

```
POST https://api.zoom.us/v2/chat/users/me/messages
```

It uses two scopes, `chat_message:write` and `chat_channel:read`. Messages sent through it are formatted as plain text or markdown, and they appear from the authenticated user.